**Does leaving a setting out of the file reset it?**

Not if the file never had it. A Claude API resource holds on to its current value for any field you didn't set. Taking out a line that used to be there is different: the value is cleared, provided the API permits clearing that particular field, and otherwise it remains as it was. These outcomes apply to agents, environments, and other resources declared as files and synced with `ant apply`, the `ant` CLI command that needs version 1.30.0 or later.